**Q: Klaviyo plugin in Claude: which tools handle events and metrics?**

Four tools in the Klaviyo plugin's Claude marketplace listing cover events and metrics: `get_events`, `get_metrics`, `get_metric` and `query_metric_aggregates`. Events have a single tool, `get_events`. Metrics have three: the plural `get_metrics`, the singular `get_metric`, and `query_metric_aggregates`, which is the only one of the plugin's 24 tools whose name begins with `query_`. The listing names these tools without describing their inputs or outputs. It separately says that users of the Klaviyo plugin can ask for performance summaries.